Suppose two teams use Claude Desktop on 3P with in-app AWS sign-in and should not have the same Amazon Bedrock permissions. One managed configuration cannot do this, because each deployment is limited to one account and role: all of its users land in the same AWS account with an identical permission set. The solution is a separate configuration profile for each team, with the profiles carrying different `inferenceBedrockSsoRoleName` values.